**Two review gaps closed in Claude Code**

A git repository configured with `status.showUntrackedFiles=no` could once trick a Claude Code status check into calling the tree clean. Version 2.1.236 ended that. The same release put Monitor commands through the same review as Bash commands by setting aside allow rules for `Monitor`. Both changes belong to auto mode, and the allow rules are set aside only while auto mode is active.